**The `user` object in List projects**

`user` holds the creator of each project returned by the Compliance API's `GET /v1/compliance/apps/projects`. It has two string fields: `id`, a tagged user ID, and `email_address`. The object is null in two cases: the creator's account has been deleted, or the creator is no longer a member of an organization the key may read.

```json
"user": {
  "id": "user_xyz456",
  "email_address": "user@example.com"
}
```